The Workspaces page in the Claude Console is where you verify that Anthropic Human Review is off after attaching a customer-owned bucket with the Admin API, in the Enterprise Frontier Safeguards (EFS) beta. Open the workspace's side panel and read **Case review by**; the value you need is **My organization**. Turning review off can take as long as 2 hours. Any other value means you should contact your Anthropic account team, and real traffic waits until you've done so.